Kofi's real-estate server sends people from Claude to property pages on his company's website by calling `ui/open-link`. He would like those pages to open without users confirming each time. He is preparing to submit the server to Anthropic's directory as an MCP connector, a server that exposes tools to Claude.

Allowed link URIs address this. They are link destinations declared with the submission, and declaring them is recommended if the server calls `ui/open-link`. Declared HTTPS origins open without a confirmation prompt, so Kofi declares his website's HTTPS origin.

His company also has a mobile app with a custom URI scheme. Declared custom URI schemes open without a prompt too, but only outside Claude Desktop. Other web links, such as an undeclared link to a city planning site, still prompt the user.